**New to the Anthropic SDK for .NET here. I'd love a record of every request my app sends to Claude while I'm developing. What's the supported way to get that?**

Write a middleware, a piece of your own code that you register with the client. The Anthropic C# SDK doesn't include a logging option, so request logging is something you add yourself. Two names matter. `Handler.Create()` is what you write the middleware with, and your logging code goes there. `Handlers` is where you set that middleware, and you do so at the time you create the client (the `AnthropicClient`). Anthropic's SDK middleware documentation has an example under "Registering middleware".